**Staging an upgrade one model at a time**

A solar installer's quoting agent uses the advisor tool, a beta feature in which a request names another model as advisor. The configuration lists Claude Sonnet 5.5 as that advisor. Wanting a cautious rollout, the developer plans to move the main model to Claude Sonnet 5.6 this week and leave the advisor line alone until next month.

That halfway state doesn't work. The advisor tool accepts fewer advisors on Claude Sonnet 5.6, and Claude Sonnet 5.5 is not among them. A Claude Sonnet 5.6 request that names Claude Sonnet 5.5 as the advisor returns a 400 error.

Both lines have to change in the same release. The developer switches the advisor to a supported model, and Claude Sonnet 5.6 itself (`claude-sonnet-5-6`) is one such choice, so the agent can use it in both roles.